One .xlsx file inside a ZIP archive is the form in which the Compliance API exports the data of a Claude Sheet (`artifact_type` `claude_sheets`). Even though a single spreadsheet file results, the Download Code Artifact Content request still has to carry `multi_file_format=zip`. Without that parameter, the call returns a `422` with `multi_file_unavailable`. The archive does not include a `files.json` index.

```bash
curl "https://api.anthropic.com/v1/compliance/apps/code/artifacts/$ARTIFACT_ID/content?multi_file_format=zip" \
    -H 'anthropic-version: 2026-10-21' \
    -H "Authorization: Bearer $ANTHROPIC_COMPLIANCE_API_KEY"
```